**Some `Hooks:` lines in my Claude Code debug log don't say "finished with status", and my `Notification` hook shows no timing at all. What am I looking at?**

In Claude Code v2.1.296 or later, the `Hooks:` line a command hook leaves in the debug log reports how the run ended, and `finished with status` is only one outcome. A run can also be logged as:

- `timed out after <N>ms`
- `cancelled`
- `moved to the background`
- `failed to start`

The missing timing on your `Notification` hook is normal. On certain events, `Notification`, `SessionEnd`, and `PreCompact` among them, a command hook writes a `completed with status` line that carries no duration. A search for durations in the log therefore won't surface hooks on those events.